Anthropic's Enterprise AI Transformation Guide, in its chapter "Step 1: Lay the foundation," sets a rhythm for watching the success metrics of an AI pilot project. It advises tracking those metrics every week so that issues are caught early, and reviewing them every month so that trends become visible. Changes to the approach should rest on data rather than assumptions. The guide says that working this way creates accountability and builds confidence in an organization's AI initiatives.